Peak season has frozen the request-building module of a ski rental shop's booking parser, and nobody may restructure it until spring. A rebuilt staging copy of the service sends the same request body as production but fails with a 400 error on every call.

The body still carries its schema in `output_format`, the deprecated Claude API field from the structured outputs beta. That field is accepted only when the request includes the beta header `structured-outputs-2025-11-13`, and without it the API returns a 400 error. Production adds the header, and staging left it out. Adding it to staging lets the frozen module keep using `output_format`.

When the freeze ends, the team can move the schema to `output_config.format`, the current field for JSON outputs (responses that follow a schema). It doesn't require a beta header.